Credentials for a stdio Model Context Protocol (MCP) server in a Claude Code plugin begin in the user's shell:

```bash
export DATABASE_URL="postgresql://localhost/mydb"
export DB_USER="myuser"
export DB_PASSWORD="mypassword"
```

The plugin's server entry, which also holds `command` and `args`, forwards them with lines such as `"DB_USER": "${DB_USER}"`. According to the authentication reference in the plugin-dev toolkit's mcp-integration skill, those lines belong in the entry's `env` object.